A mortgage-comparison site shows visitors an expandable box with the assistant's reasoning, so they can see why one loan ranked above another. Chiara is preparing a move to Claude Opus 4.8 and wants that box to keep working.

There is a silent default to handle. On Claude Opus 4.8 and Claude Opus 4.7, an app has to opt back into thinking summarization with this setting:

```text
thinking.display: "summarized"
```

Chiara can let the `claude-api` skill add it. The skill is an open-source Agent Skill bundled with Claude Code, and `/claude-api migrate` moves a codebase to a newer model. When the app surfaces reasoning to its users and the target is one of those two models, the migration opts back into summaries. Her reasoning box meets that condition, so the setting goes into her requests.